Context editing is a Claude Developer Platform capability, introduced on September 29, 2025 for use with Claude Sonnet 4.5, that automatically clears stale tool calls and tool results from within the context window when the conversation approaches token limits. It removes this content while preserving the conversation flow. According to Anthropic, this extends how long agents can run without manual intervention, and it raises effective model performance because Claude focuses only on relevant context.